Moving a warehouse planner from the day team to the night team takes two steps in a grocery distributor's Python tool: put them on one, take them off the other. The developer wrote the first line, copied it, and changed only the method name. The second line is wrong.

In the Anthropic Python SDK, the two calls that change Claude Enterprise group membership don't mirror each other. `members.add` takes the group ID as its positional argument and the person as `user_id=`. `members.remove` takes the user ID positionally and the group as `rbac_group_id=`.

```python
import anthropic

client = anthropic.Anthropic()
members = client.beta.organization.rbac_groups.members

def move(user_id, from_group, to_group):
    members.add(to_group, user_id=user_id)
    members.remove(user_id, rbac_group_id=from_group)
```

Both calls sit in the SDK's beta namespace and need an Enterprise Admin API key with `write:rbac_groups`. Both return 400 for `scim` groups, whose membership the identity provider manages.